Setting up a fresh Python environment for a script that sends messages to Claude starts with getting Anthropic's SDK onto the machine. One pip command does the installation, and one import line at the top of the script brings the Claude API library into scope. Both use the single word `anthropic`, so the shell command reads `pip install anthropic` and the first line of the script reads as follows:

```python
import anthropic
```